**Which openshell-policy parts upstream features would replace**

Several home-built parts of openshell-policy, the Claude Managed Agents reference in claude-quickstarts, are meant to give way to NVIDIA OpenShell features once those ship. The write path of `promote` maps to `promoted_policy_artifact`. Expiring session grants automatically, a part of `shrink`, maps to `ephemeral_lease` durability. The ceiling proof inside `grow`, along with approval via the gateway API, maps to an organization ceiling plus the `trusted_agent_within_ceiling` approval mode. These three upstream items are planned in OpenShell's RFC 0002, titled "Agent-Driven Policy Management".